`subject_prefix: "repo:your-org/your-repo:*"` pins a GitHub Actions federation rule to a single repository. In Workload Identity Federation (WIF) for the Claude API, this field of the rule's `match` block is checked against the `sub` claim of GitHub's identity token. With the repository named in the value, other repositories in the organization do not match.

```json
"match": {
  "subject_prefix": "repo:your-org/your-repo:*"
}
```